**`/init`, `/memory`, `/mcp` and `/permissions` in Claude Code**

These four commands cover a first Claude Code session in a repository. `/init` generates a starter `CLAUDE.md` file, and `/memory` is run afterwards to refine it; the exception is a repository that already has an `AGENTS.md`, where that step is not needed. `/mcp` sets up any servers the project needs, and `/permissions` sets your approval rules. For subagents, which take on side tasks that Claude delegates, ask Claude to create the ones you want.